Path traversal is, in the words of the `build-mcpb` security reference in Anthropic's `mcp-server-dev` plugin, "The #1 bug in local MCP servers." It occurs when a path supplied to a tool ends up outside the root directory it was meant to stay in. Whenever a server takes a path parameter and joins it to a root, the reference says to resolve the result and check containment. A simple test such as `String.includes("..")` is not sufficient, since it misses encoded and symlink-based escapes.